**Q: What is the Saga plugin in the Claude marketplace?**

Saga — Project Tracker for AI Agents is a plugin listed in the Claude marketplace, and it works as an MCP server that AI agents use to track project work. Its listing calls it "a Jira-like project tracker MCP server for AI agents." According to the listing, Saga is backed by SQLite, scoped per project, and comes with a full hierarchy and activity logging. The stated purpose is summed up in the phrase "so LLMs never lose track." The full hierarchy in that description runs Projects > Epics > Tasks > Subtasks, and the activity logging records every mutation automatically.